A pottery studio's glaze formulas guide its kiln-advice agent, and the developer typed them directly into the Terraform configuration. He later finds every formula readable in Terraform's state file and would rather they weren't copied there.

The Anthropic Terraform provider (beta) publishes a folder of files as a skill through `anthropic_skill`. Each `file` block sets `path` and exactly one of `content` or `source`. Text written as `content` is stored in state in plain text. A file given as `source`, a path on disk, leaves only its hash in state. Moving the formulas to a file solves his problem:

```hcl
file {
  path   = "glaze-guide/formulas.md"
  source = "skills/glaze-guide/formulas.md"
}
```

Every `path` starts with the same top-level folder, which holds `SKILL.md` directly and must match the `name` in its frontmatter. Binary files also work with `source`.